**Q: My understanding is that the Discord event skill from Automations.app handles more than the initial promo, like cancellations too. Is that correct?**

That's correct. In the Discord Messages Skills by Automations.app plugin, listed in the Claude marketplace, the skill `discord-community-event-promotions` drafts five kinds of event copy for Discord: promotion, reminder, agenda, cancellation and attendance. Its description adds two conditions on the content, namely exact time zones and verified access details. So a cancellation notice is in scope just as much as the first promotional post. The skill produces the wording only, since the plugin is instruction-only and does not send messages.